An investigator at a payments company traces money by hand: look up who an account paid, then who those accounts paid, and repeat. Her developer wants the review agent to follow the trail in one call.

The graph builder in the Claude Cookbook's MongoDB Atlas recipe for Claude Managed Agents does this. The Python function `build_graph_pipeline` matches transactions sent by one account, then walks from recipient to sender with `$graphLookup`:

```python
[
    {"$match": {"sender.account_number": account_id}},
    {"$graphLookup": {
        "from": collection,
        "startWith": "$recipient.account_number",
        "connectFromField": "recipient.account_number",
        "connectToField": "sender.account_number",
        "as": "chain",
        "maxDepth": max_depth,
        "depthField": "depth",
    }},
]
```

By default `max_depth` is 4 and `collection` is "transactions". The linked transfers arrive in a `chain` array, each tagged with its `depth`. The developer runs this pipeline with `pymongo` behind a custom tool so that the Managed Agent can request a trace for any account.